**Launch day doesn't clear a tester's monthly limit**

Suppose an organization saved a $40 USD monthly limit while a Linked billing app (Claude Platform OAuth, beta) was in testing. After launch the limit is still $40 USD, and raising or removing it is up to the customer. Before launch, neither the person who linked nor the organization's Admin and Billing members in the Claude Console could have removed it or gone past $50 USD. These restrictions are the spend cap rules for apps that aren't live.